# Timeline of a Zoom RTMS integration, from install to first video frame

Zoom RTMS sends live media to an app over WebSocket connections. The stages below show where problems arise, using the RTMS troubleshooting guide in the partner-built Zoom plugin of Anthropic's knowledge-work-plugins repository.

**Stage 1: preparing the runtime.** The guide blames SDK segmentation faults on Node.js versions below 20.3.0, and `node --version` shows the installed release. To fix an old one, run `nvm install 24` and `nvm use 24`, clear the cache with `npm cache clean --force`, remove `node_modules` and `package-lock.json`, then run `npm install`.

**Stage 2: reading the payload.** Developers working with webinars often search for `webinar_uuid`. Webinar payloads use `meeting_uuid` instead, and the signature, connection flow and protocol match those of meetings.

**Stage 3: connecting.** Status code 0, `STATUS_OK`, means success, while code 3, `STATUS_INVALID_SIGNATURE`, means the signature was rejected. Two codes signal an existing connection: 8, `STATUS_DUPLICATE_SIGNAL_REQUEST`, applies to signaling, and 16, `STATUS_DUPLICATE_MEDIA_DATA_CONNECTION`, applies to media.

**Stage 4: subscribing to a participant.** For one person's video, the media socket is opened with `VIDEO_SINGLE_INDIVIDUAL_STREAM`. The app handles `PARTICIPANT_VIDEO_ON` and `PARTICIPANT_VIDEO_OFF`, selects one `user_id`, sends `VIDEO_SUBSCRIPTION_REQ` and waits for `VIDEO_SUBSCRIPTION_RESP`.

**Stage 5: changing participants.** RTMS supports a single participant stream at any time. Sending a new subscription for a different `user_id` replaces the stream that was being received.